**I thought the chat in Claude Design was only for giving edit orders. Can it actually give me feedback or options?**

It can do both. Besides requesting changes, you can use the Claude Design chat to explore other directions with a prompt like "Show me 2–3 alternative layouts for this page." You can also ask Claude to explain why it made particular design decisions, to suggest improvements to what is on the canvas, or to review the design for accessibility.